Failing "Test setup" in the Claude Console, or a later check, is the result of removing a required lifecycle rule from a customer-held Enterprise Frontier Safeguards (EFS) bucket on Amazon S3, or of adding an expiry rule to it. The Terraform setup defines eleven rules, and they should be left exactly as given. Nine target a prefix. The remaining two span the whole bucket: one cancels multipart uploads still unfinished 7 days after they began (`anthropic-abort-incomplete-multipart`), and the other clears expired object delete markers (`anthropic-expire-delete-markers`).